**Q: Can someone show a curl command for fetching a federation issuer from the Claude API?**

This request calls the Get Federation Issuer endpoint, which returns one registered external OIDC identity provider:

```bash
curl https://api.anthropic.com/v1/organizations/federation_issuers/$FEDERATION_ISSUER_ID \
    -H 'anthropic-version: 2026-10-21' \
    -H "Authorization: Bearer $ANTHROPIC_API_KEY"
```

Set `FEDERATION_ISSUER_ID` to the issuer's `fdis_...` ID. Don't let the variable name `ANTHROPIC_API_KEY` mislead you: the bearer value must be an OAuth access token with the `org:admin` scope, obtained from `ant auth login --scope org:admin` or a workload identity federation rule. An Admin API key is not accepted here. The `anthropic-version` header is optional.